Marta runs operations for a small furniture importer and wants an internal tool where staff drop in a supplier contract or a screenshot of a sales chart and ask about it. Her developer had planned to have staff retype the figures by hand first.

The Claude API removes that step, because Claude can answer questions about images and PDFs directly. Given a sales chart, Claude can name the month with the highest sales. Given a contract, it can find the refund deadline.

The developer sends the file and the question together in one request. The message's `content` becomes a list of two content blocks: one block holds the image or PDF, and a second block holds the question as text. Placing the file block first tends to produce better answers.